**An edit to the cluster gets reverted mid-procedure**

You set a new server API key for self-hosted Claude Managed Agents on Kubernetes and scale the server to zero, and then the change is undone or the pods return. A deployment tool acting on its own can do that. The feature to switch off in advance is automated sync, as found in Argo CD. Keep it disabled until the whole deployment is running and the definition that the tool syncs from agrees with what you deployed.